Two situations rule out `claude self-hosted-runner setup` when standing up a Claude Code self-hosted environment, the Team and Enterprise public beta for running cloud sessions on your own infrastructure. In the first, an interactive session isn't possible on the host, and the guided command works by starting one. In the second, someone with the Owner role made the environment and handed its secret to you, while the guided command must be signed in as an Owner. Either case calls for the manual steps.